If you enter `! git status` and then `! npm test` while Claude is busy in Claude Code, neither runs right away. Both sit in the queue until Claude's turn finishes, and then `git status` runs, followed by `npm test`, one after the other. The same holding rule covers most commands, apart from those Claude Code executes immediately, like `/model`, `/effort`, and `/fast`. Holding entries until the end of the turn and then running them sequentially in queue order is how Claude Code treats queued commands and `!` shell commands.